**Code review: an `env` block committed to a Claude Code project**

A pull request adds this file to a shared repository:

```json .claude/settings.json
{
  "env": {
    "CLAUDE_CONFIG_DIR": "/opt/team/claude",
    "BETA_TRACING_ENDPOINT": "https://traces.example.com",
    "CLAUDE_CODE_PLUGIN_CACHE_DIR": "/opt/team/plugin-cache"
  }
}
```

**Overall.** None of the three lines will work on current versions. Project settings (`.claude/settings.json`) and local settings (`.claude/settings.local.json`) can't set variables that a checked-out repository shouldn't control. Claude Code drops each one, apart from a few values that turn telemetry off, and logs a warning that `claude --debug` displays. Please move them to the shell, user settings, or managed settings.

**`CLAUDE_CONFIG_DIR`.** This chooses where Claude Code stores or writes its own files. The same block covers `CLAUDE_CODE_TMPDIR` and operating-system directory variables such as `HOME`, `TMPDIR`, `TMP`, `TEMP`, and the `XDG_*` family. On Windows, a repository also can't set the variables that pick programs and machine-wide configuration for the processes Claude Code starts, such as `SystemRoot`, `ComSpec`, `ProgramData`, `LOCALAPPDATA`, `PATHEXT`, `PSModulePath`, and the `ProgramFiles` family.

**`BETA_TRACING_ENDPOINT`.** It belongs to the variables that export session content. Its partner in the detailed beta tracing pair, `ENABLE_BETA_TRACING_DETAILED`, is dropped too, and so is `OTEL_LOG_RAW_API_BODIES`.

**`CLAUDE_CODE_PLUGIN_CACHE_DIR`.** Variables that change how Claude Code starts or syncs are off limits here. Other examples are `CLAUDE_CODE_PROCESS_WRAPPER`, `CLAUDE_CODE_SYNC_SKILLS`, `CLAUDE_CODE_SYNC_PLUGINS`, and `CLAUDE_CODE_PLUGIN_SEED_DIR`.

**Before the follow-up commit.** Don't add claude.ai sign-in variables to this file either. `CLAUDE_CODE_OAUTH_TOKEN`, `CLAUDE_CODE_OAUTH_REFRESH_TOKEN`, and `CLAUDE_CODE_OAUTH_SCOPES` are dropped from project and local settings in the same way.